Fixing a failure at its root need not involve a long patch. If a Claude-powered app fails eval cases because it lacks one fact, adding that fact finishes the job; the same can hold for a new tool or a different `effort` value. What qualifies a hill-climbing change for a round is whether the eval can see its effect. The principle is stated as effect being the measure, not diff length.